**Q: I'm new to admin work on our Claude Enterprise account. What can I actually do with the Plugins API?**

The Plugins API lets a Claude Enterprise organization manage its plugins from code. It supports six jobs:

- Take an inventory of the plugins in the organization.
- Publish plugins, and new versions of existing plugins, from your own pipelines.
- Pick the version of a plugin that members are served.
- Decide who is allowed to use each plugin.
- Download a plugin's files so that someone can review them.
- Check a Git marketplace before you connect it.

Calls go to paths under `/v1/organizations/plugins` and `/v1/organizations/plugin_marketplaces`, and they are authenticated with an Enterprise Admin API key.